# Worked Example: Replacing an Earlier PIA

Suppose a team using the privacy-legal plugin from anthropics/claude-for-legal asks the `pia-generation` skill for a Privacy Impact Assessment (PIA) on a feature that it has assessed before. The command takes a feature name or description, and a PRD link is the alternative input for the intake.

```
/privacy-legal:pia-generation "Location sharing feature"
```

**The scan.** Before writing, the skill calls for a search of the outputs folder for work on the same feature, activity or counterparty. It looks for `use-case-triage` results, earlier `pia-generation` outputs and `dpa-review` outputs for in-scope vendors, the last of which inform subprocessor, cross-border and retention risk. Assume that a triage and an older PIA are found.

**Citing the triage.** The triage's risk rating, mandatory conditions and concerns are the entry point, cited with this template:

> "Prior triage ([date]) rated this [risk level] and required [conditions]. This PIA builds on that finding — [which conditions are satisfied, which remain, which are re-scoped]."

**Reconciling with the older PIA.** A second template applies:

> "This PIA supersedes the [date] PIA because [reason — scope change, new data category, vendor change, regulatory change]. Conclusions carried over: [X]. Conclusions revised: [Y, because Z]."

The skill's reason is that silently different conclusions on the same activity form a contradiction that a reviewing attorney cannot see.

**Setting severity.** Under the plugin's cross-skill severity floor rule, the upstream rating carries forward as a minimum. Had the triage rated the activity high-risk, the new PIA could not conclude low-risk without stating why and what changed.